**What words make the launch-watcher agent in claude-for-legal treat a launch as an AI governance matter?**

The Product Counsel Plugin's launch-watcher agent looks for "AI", "ML", "model", "LLM", "GPT", "Claude", "Gemini", "Copilot", "machine learning", "neural" and "algorithm". It also catches "generated", "generative", "synthesized", "recommendation", "prediction", "scoring", "classification", "fine-tun", "train" and "embeddings". AI vendor names count too, such as "OpenAI", "Anthropic", "Google AI", "Cohere", "Mistral" or similar. Some words are conditional: "automated" or "auto-" counts when combined with a decision or action, and "personalized" or "intelligent" count when they appear in feature descriptions.